**Copying the Skills guide example onto a self-hosted server**

*I'm working through the hosted Skills guide, but my client points at our own Claude Managed Agents server. The examples attach ready-made skills from Anthropic. Do I just keep those lines?*

Those lines have to change. The prebuilt skills that appear in that guide's examples aren't available on a self-hosted Claude Managed Agents server. Your agents get skills from custom skills that you upload. When you package one, put all of its files inside a single top-level folder:

```text
my-skill/SKILL.md
```

Any other files that belong to the skill go in `my-skill/` too. Then give the agent your uploaded skill in the place where the example used a prebuilt one.